The Zoom User OAuth authorization URL is where an app redirects users so that they can grant it permission. The Zoom plugin's Authentication Guide gives this form:

```
https://zoom.us/oauth/authorize?response_type=code&client_id={clientId}&redirect_uri={redirectUri}&state={state}
```

It takes four parameters. `response_type` is always `code`. `client_id` is the client ID of the OAuth app. `redirect_uri` must match a URI registered for the app. `state` is a random string that provides CSRF (cross-site request forgery) protection.